Organizations on a Claude Enterprise plan that are eligible for Project tags can have Claude Code usage appear in their usage reports grouped by claude.ai Project. Both the plan and the eligibility are needed. On the user's side, Claude Code must be v2.1.305 or later, and the Project is named with the `attributionProject` settings key.